**Q: I've seen an 80% figure attached to ZoomInfo and Anthropic's prompt generator. What exactly dropped by 80%, and who said so?**

The figure refers to the time spent refining prompts, and it comes from Spencer Fox, Principal Data Scientist at ZoomInfo. He was quoted in Anthropic's May 20, 2024 announcement of the Console prompt generator: "We built a new RAG application and reached MVP in just a few days, reducing the time it took to refine prompts by 80%." RAG stands for retrieval-augmented generation, and MVP for minimum viable product. Fox also said of the feature, "It highlighted techniques I hadn't been using to boost performance, and significantly reduced the time spent tuning our app."